"The analysis itself was the deliverable" was an early realization for PwC partner Ussama Baggili, who saw that the work of thinking through a problem before any coding could be polished and delivered. The finding altered his view of who should use the tool that produced it, Claude Code. Coding had been his starting point, but he found that analysis made up a lot of what Claude Code did well. In his Q&A with Anthropic, he described PwC's broader aim as shifting people's thinking by having them treat Claude as a capable colleague.